A recipe app written in Go sends the same request body to two Claude models. One reasons before answering and the other doesn't, although the code never asks for reasoning. The developer wonders whether a setting leaked in from somewhere.

The difference comes from the default that applies when a Claude API request leaves out the `thinking` parameter, which is spelled `Thinking` in the Go and C# SDKs. That default is set by the model:

- On Claude 5 and later models, and on Claude Mythos Preview, thinking is on.
- On all other models, thinking is off.

An unchanged request can therefore behave differently after a model switch. If the recipe app would prefer no thinking, the developer has to check the specific model first, because whether thinking can be disabled, and at which effort levels, differs from model to model.